**Verified listing requirement for connector sign-up**

A Verified listing is a prerequisite for sign-up with Claude from a connector, the beta feature that lets new users register for a developer's application while adding its connector in Claude. A Community listing doesn't satisfy the requirement. Two further conditions apply to the Verified listing itself: it must be published, and it must have one server address.